**Can a private offer discount be backdated to cover Claude Platform on AWS calls we made earlier?**

It can't. A private offer's discount on Claude Platform on AWS begins at acceptance, and usage incurred before that point never receives it retroactively. Two timing rules follow from this. Customers who hold an Amazon Bedrock private offer should talk to their Anthropic or AWS account representative before signing up, so that the discount applies from the very first request. Teams migrating from an existing Anthropic organization with a private offer in play should complete the AWS Console sign-up before the offer is accepted. Any requests you send between sign-up and acceptance are billed without the discount.